Claude Opus 5.6 and Sonnet 5.6 System Card is the name of one document that covers two models. A system card gives detailed documentation of Claude models, and this one treats Claude Opus 5.6 and Claude Sonnet 5.6 together. Its address is https://www.anthropic.com/document/claude-opus-5-6-sonnet-5-6-system-card, where both model names appear and each version number is written with a hyphen as `5-6`.